**Q: Why did context length matter so much to Gradial?**

The 1-million-token context window with maintained reasoning quality was one of two capabilities that separated the Claude models current at the time from the other models Gradial tested, according to Anthropic's case study on the marketing platform's use of Claude Opus 4.7. The other was structural awareness. Doug Tallmadge, Gradial's co-founder and CEO, explained: "When we can feed the model a full brand guideline document, a page's complete component structure, and detailed authoring instructions without needing to compress or chunk, the output quality goes up measurably." He summarized the reason this way: "Less compaction means fewer lost constraints."